**Why does `plugin.name` say "third-party" on some Claude Code subagent events, and why is it missing on others?**

Two rules of the `claude_code.subagent_completed` OpenTelemetry event explain this. First, `plugin.name` and `plugin_id_hash` are present for agents that a plugin provides, so an event for an agent from elsewhere has no plugin to report.

Second, the name is passed through verbatim only for plugins from the official marketplace. Any other plugin's name is replaced with `"third-party"`, unless you set `OTEL_LOG_TOOL_DETAILS=1`:

```bash
export OTEL_LOG_TOOL_DETAILS=1
```

With that variable in the environment where Claude Code runs, the event keeps the plugin's actual name.